**Q: I'm clicking around the Claude Console and want a workspace whose data goes to one customer's own bucket. Which options do I pick?**

Open the Workspaces page in the Claude Console and follow **Create workspace**. For a customer-linked workspace with Enterprise Frontier Safeguards (EFS) on Claude Platform, make these selections:

- **Use this workspace exclusively for one of your customers**
- **Enterprise Frontier Safeguards**
- The customer's bucket, chosen for both storage settings
- The customer's encryption key, if you registered one

This setup requires the Organization Admin role, and the customer's Amazon S3 or Google Cloud Storage bucket has to be connected first. Check the customer before you finish, because the workspace's customer can't be changed or removed afterward.